**Q: `reg-feed-watcher` in claude-for-legal is useless without a paid regulatory feed, correct?**

Not correct. The skill, in the regulatory-legal plugin of anthropics/claude-for-legal, pulls from three feed tiers, and every installation has the first one. Tier 1 is the free feeds, always active: the Federal Register API and direct regulator RSS. Tier 2 is the paid feeds, namely a paid regulatory feed MCP and the CourtListener MCP, each queried for updates since the last check date and filtered to the regulators on your watchlist. Tier 3 is manual entry, where you paste regulatory text or a summary yourself. Tiers 2 and 3 are additive, so the skill tells Claude to use them if configured and skip them if not.